`AnthropicAWS` is the Python SDK client for Claude Platform on AWS, the Anthropic-operated access to Claude through AWS. It is installed with `pip install -U "anthropic[aws]"`. Called with no arguments, it reads the AWS region and the Claude workspace ID from the `AWS_REGION` and `ANTHROPIC_AWS_WORKSPACE_ID` environment variables.

```python
from anthropic import AnthropicAWS

client = AnthropicAWS()
client.messages.create(
    model="claude-opus-5-6",
    max_tokens=1024,
    messages=[{"role": "user", "content": "Hello"}],
)
```